**Keeping the original chunk apart from its generated context**

Although a chunk and its Claude-written context are joined for embedding, the Claude Cookbook contextual retrieval guide (September 13, 2024) records them separately. The raw text goes into `original_content` and the generated description into `contextualized_content`. Two document-level values, `doc_id` and `original_uuid`, and two chunk-level values, `chunk_id` and `original_index`, are saved beside them. Together these six entries form the per-chunk metadata of the Python class `ContextualVectorDB`.

```python
"original_content": chunk["content"],
"contextualized_content": contextualized_text,
```